To let Claude search for data and then analyze it with Python in a Claude API request, a developer declares two Anthropic-provided tools, each with a `type` string and a `name`:

```json
{
  "tools": [
    { "type": "web_search_20260209", "name": "web_search" },
    { "type": "code_execution_20260521", "name": "code_execution" }
  ]
}
```

The first entry, `web_search_20260209`, finds sources. The second, `code_execution_20260521`, runs the analysis. This fragment is just the `tools` array, and it is the configuration for the research agent pattern.